`user.custom_tool_result` returns the output of a custom tool, one that the client runs itself, to a Claude Managed Agents (beta) session. It has `custom_tool_use_id` set to the call event's ID, a `content` array with a text block, and `is_error`. The TypeScript reference loop catches an exception from the tool, reports it as `Tool failed: ...` with `is_error: true`, and replaces empty text with `"(no output)"`. Here `callTool` is your tool runner and `send` posts the event.

```typescript
let text: string;
let isError = false;
try {
  text = await callTool(call.name, call.input, signal);
} catch (error) {
  text = `Tool failed: ${error}`;
  isError = true;
}
await send(
  {
    type: "user.custom_tool_result",
    custom_tool_use_id: call.id,
    content: [{ type: "text", text: text || "(no output)" }],
    is_error: isError
  },
  signal
);
```